A team lead named Dmitri cannot work out why Claude Code blocks a certain command on his machine, and he has been opening settings files one by one to find the cause. Typing `/permissions` in Claude Code is the faster route. The command opens a dialog for viewing and managing tool permissions. It lists every permission rule and shows, for each one, the `settings.json` file it comes from, so Dmitri can see which file holds the rule that is blocking him.

The dialog has one more part when auto mode is available to the session. Auto mode uses a classifier to review actions in place of the user, and the classifier's rules appear under the dialog's **Auto mode** tab.